BoldTrail BackOffice is a Claude marketplace plugin whose listing says it can be used to send real estate documents for e-signature. Its listed document and e-signature tools include `create_signature_package`, `convert_document_to_signature_package`, `approve_review_document` and `assign_document_to_transaction_task`. The first two names refer to signature packages, the third to approving a review document, and the fourth to assigning a document to a transaction task.